Attaching an Amazon Bedrock memory store to a session calls for the store's unique identifier, a string that begins with `memstore_`. A store's name doesn't have to be unique, whereas this identifier is. For a store managed with the Anthropic Terraform provider, the identifier is available as the read-only `id` attribute of the `anthropic_beta_bedrock_memory_store` resource.